A Claude Platform workspace's permitted and fallback inference geographies can be set programmatically through the Admin API, either when creating the workspace or when updating it. The fields `allowed_inference_geos` and `default_inference_geo` are nested inside an object called `data_residency`. Update Workspace preserves whatever the request omits, so the fragment below changes only the fallback and leaves the allowed list as it was. The new default has to be among the allowed geos.

```json
{
  "data_residency": {
    "default_inference_geo": "us"
  }
}
```